**How ACME Tickets counts the tickets still available**

Availability in the entertainment demo of anthropics/commerce-agents is capacity minus three groups of tickets: those sold, those held and those offered. That figure comes from `remaining()`. A hold lasts until `HOLD_TTL_S` runs out, a return turns into an offer to the waitlist, a transfer can still be cancelled, and no charge is ever made. All of this lives in one class used by both the storefront and merchant backends, `TicketingEngine` in `api/ticketing.py`.